**Why an explanation from a response-blocking hook never shows up**

A developer blocks a user's answer to an MCP elicitation (a server's request for input) and adds a message to the hook's JSON, but nothing comes of it. Claude Code throws away three output fields on the `ElicitationResult` event: `reason`, `systemMessage` and `continue`. Switching to another `action` does not bring them back. In this output the decline applies while the message is dropped:

```json
{"systemMessage": "Blocked by hook", "hookSpecificOutput": {"hookEventName": "ElicitationResult", "action": "decline"}}
```